Absence from the list of models with preserved thinking doesn't exempt a Claude model from account-based drops of earlier reasoning. Preserved thinking decides which thinking blocks sent back from previous turns a model can use, and it is listed for nine models. Separately, the Claude API can drop another account's thinking block once that account has lost good standing, and the model then answers without it. One model that is covered by the drop rule yet missing from the nine is Claude Opus 5.